**Q: Can I just turn on MCP tunnels in my Claude Platform account? And we also have Claude Enterprise, so do the same security runbooks cover both?**

Not quite, on either point. MCP tunnels on Claude Platform are in research preview, and you have to request access before you can try them. The request form is at https://claude.com/form/mcp-tunnels.

The runbooks are separate too. Claude Enterprise has its own procedures for three tasks: tracking MCP tunnel expiry dates, responding to a compromised tunnel, and removing a tunnel. If the tunnel you operate belongs to Claude Enterprise, follow the Enterprise steps for those jobs. The Claude Platform guidance on hardening, breach response and teardown is written for tunnels on Claude Platform.